Claude's product surfaces come online in a specific order in most pilots, according to Anthropic's Claude adoption roadmap for financial firms. Skills and plugins arrive first because they are low-risk and high-reuse. The Microsoft 365 add-ins follow, extending what the pilot team has built into Excel, PowerPoint, Word and Outlook. Claude Cowork tends to come in at the back end of the pilot, when the team is ready to move from single-document work to project-level work that spans files and apps.